Should the app offer an "Add credit" button? A used-book seller's description writer shows one whenever a batch stalls, including batches that the seller halted herself.

The batches are dynamic workflow runs in Claude Managed Agents (beta). Their pause event, `workflow_run.status_idle`, doesn't say why the run is idle: the session budget or your interrupt could be the cause. The evidence is elsewhere.

First check the session's `stop_reason`. A value of `budget_reached` tells you the budget is behind the pause.

The session may report `requires_action` instead, which means that a thread waits on your client. In that case, look for a `session.thread_status_idle` event with `stop_reason` `budget_reached` from one of the session's threads, or compare the session's `usage.list_cost` with its budget. The budget's amount is in cents, so "500" is $5. Show the button only when one of these checks points to the budget.